`budget` on a Claude Managed Agents session and `task_budget` on the Messages API are different features. The session budget is a hard, platform-enforced cap on one session, denominated in dollars and given in cents as an integer string, so `"500"` is $5:

```python
session = client.beta.sessions.create(
    agent=AGENT_ID,
    environment_id=ENVIRONMENT_ID,
    budget={
        "type": "limit",
        "max_list_cost": {"amount": "500", "currency": "USD"},
    },
)
```

In this Python SDK example, new model requests stop at $5 of list cost, though the request that crosses the cap completes. `task_budget` counts tokens, is advisory, and lets the model pace itself within one agentic loop.